December 9, 2026, is the cutoff for getting a sensitivity label's name from the Compliance API: earlier uploads come without one. A later upload date doesn't guarantee a name either, because some files don't store it. Where it exists, the name taken from the file is available through chat messages and file metadata, never through the Activity Feed. It arrives on an entry of `purview_sensitivity_labels.labels`, the beta list of a file's Microsoft Purview labels for Claude Enterprise organizations, as `label_name`.